**Q: I want to turn on extended thinking in the Claude API. Which parameter should I read up on first?**

Start with `budget_tokens`. It is one of the parameters that configure extended thinking on Claude Platform, and it has requirements of its own, so read those before you choose a value. Anthropic's extended thinking documentation on platform.claude.com covers the thinking parameters, the `budget_tokens` requirements and usage examples. Thinking configuration on Claude Platform also varies from model to model, so confirm how your target model is configured before you copy an example that sets `budget_tokens`. Adaptive thinking is a separately documented feature and has its own setup instructions.